The Claude Tag reference is a beta page of the organization API documentation on platform.claude.com, found at `/docs/en/api/beta/organization/claude_tag`. It defines two groups of object types. The first group covers Claude Tag settings on Slack channels and workspaces, including `BetaClaudeTagSettings`, `BetaClaudeTagGuestPolicy` and `BetaClaudeTagReplyMode`. The second group consists of error-detail objects, such as `BetaBundleLimitExceededErrorDetails`, and each of these carries an `error_code` string.